Some emails are tied to a customer's lifecycle stage or to a customer event, such as an abandoned cart message or a post-purchase follow-up. Welcome, onboarding, trial activation and win-back emails belong to the same group. Within Email Design & Copy - Automations.app, a plugin in the Claude marketplace, the skill that designs and writes these as finished responsive HTML is `design-lifecycle-email`.